**Q: I get pulled into meetings constantly. Can I stop the privacy-legal setup halfway without losing my answers?**

You can. Say "pause", "stop" or "let me come back to this", and the cold-start-interview skill of privacy-legal (anthropics/claude-for-legal) has Claude write a partial configuration to `~/.claude/plugins/config/claude-for-legal/privacy-legal/CLAUDE.md` with this comment at the top:

```
<!-- SETUP PAUSED AT: [section name] — run /privacy-legal:cold-start-interview to resume -->
```

Unanswered fields get `[PENDING]` markers, which are distinct from the `[PLACEHOLDER]` markers used for questions you chose to skip. When you run `/privacy-legal:cold-start-interview` again, the skill tells Claude to say where you paused, offer to pick up there or start over, and not re-ask questions you have already answered.